For every new client, Samir's marketing agency opens a dedicated Zoom Team Chat space, edits its details as the project changes and deletes it at the end. Samir is wiring this into the agency's project tool and needs the permission names.

The Chat Channels table in the granular OAuth scopes reference of the Zoom plugin for Claude (anthropics/knowledge-work-plugins) pairs each channel endpoint with its scope, the permission string an app requests:

- Create a channel: `team_chat:write:user_channel`
- Get a channel: `team_chat:read:channel`
- Update a channel: `team_chat:update:channel`
- Delete a channel: `team_chat:delete:channel`
- List user's channels: `team_chat:read:list_user_channels`

Each has an `:admin` variant, such as `team_chat:write:user_channel:admin`. In this table, creation names the resource `user_channel`, while get, update and delete name it `channel`. The separate Chat Channels (Account-level) table lists `user_channel` scopes for its own get, update and delete endpoints.